**Asking for a deeper scan of some code or of your branch**

A deeper look than the default `medium` scan takes only a few extra words at the Claude Code prompt. For one part of the codebase, enter `/claude-security scan my public API code at high`. For the changes on your branch, enter `/claude-security scan my branch at high`. The words `at high` name the scan effort, the Claude Security plugin's setting for scan depth, and naming it in the request is how you choose it.